`CLAUDE_CODE_EVEN_MORE_DANGEROUSLY_SKIP_PERMISSIONS` does nothing when the VS Code extension's chat panel or the Desktop app runs the Claude Code session. There, `rm` and `rmdir` commands on critical paths keep their usual prompt or denial in `bypassPermissions` mode. Start `claude` in a terminal instead, for example an IDE's integrated terminal. The variable needs Claude Code v2.1.311 or later, and because it lets `rm -rf ~` run without asking, set it only in an isolated environment whose contents you can afford to lose.